A fourth-grade teacher has watched students stall on a worksheet word nobody taught them, and she has also been surprised by wrong ideas she did not see coming. Two sections of a science plan from Anthropic's `k12-lesson-plan-creation` skill cover these problems.

Vocabulary is a reference list of the terms the lesson introduces, with student-friendly definitions. A term appears because a phase teaches it, anchored to something concrete such as the diagram, an analogy or what students just observed. If a student page uses a term that no phase teaches, the skill counts that as a gap in the lesson, not in the list.

"Anticipated student ideas & misconceptions" holds up to 3 entries. Each is formatted as *What students think* / *Why it persists* / *Teacher move*, so every entry ends with an action for her to take.